**The `ports` list in a Claude Tag domain entry**

`ports` belongs to the `match` object, which selects the requests that a Claude Tag domain entry applies to. Its items are port numbers from 1 to 65,535. The two entry kinds treat `null` differently: a block entry accepts `"ports": null` and then matches every port, while an allow entry's `ports` must be a list.

```json
{"match": {"hosts": ["example.com"], "ports": null}, "action": {"type": "block"}}
```

The field is part of the Claude Tag API, currently in beta and open to Claude Enterprise organizations only.